To find what separates a business's most valuable quarter of customers from its least valuable quarter, six dimensions are listed for comparison. They cover arrival channel (referral, search, ads or walk-in), first purchase, season or month of arrival, industry or trade, geography (urban or rural, and distance from the owner), and company size measured by employees, locations and revenue band. The list belongs to the Ideal Customer Profile method in the lead-finder skill of Anthropic's Small Business plugin.